**Making newly enabled tools wait for approval**

Suppose a support agent on Claude Managed Agents (beta) drafts replies with `read` and `write` and consults a help center with `web_fetch`. Months later someone enables another built-in tool and forgets to give it a permission policy. That tool's calls should pause for approval rather than run unchecked. Placing `"permission_policy": {"type": "always_ask"}` inside `default_config` produces this fallback, shown here in Python:

```python
{
    "type": "agent_toolset_20260401",
    "default_config": {
        "enabled": False,
        "permission_policy": {"type": "always_ask"},
    },
    "configs": [
        {"name": "read", "enabled": True,
         "permission_policy": {"type": "always_allow"}},
        {"name": "write", "enabled": True,
         "permission_policy": {"type": "auto"}},
        {"name": "web_fetch", "enabled": True,
         "allowed_domains": ["help.example.com"],
         "permission_policy": {"type": "auto"}},
    ],
}
```